**Q: Python SDK, manual loop. My second request sends only the tool outputs. What should it contain?**

Send the whole history. Extend `messages` with two entries: Claude's own turn (`response.content`, from the first `client.messages.create` call) and one user message whose content is the list of all `tool_result` blocks. Then call the Claude API again with the updated `messages` and the same `tools`:

```python
messages.extend(
    [
        {"role": "assistant", "content": response.content},
        {"role": "user", "content": tool_results},
    ]
)

final_response = client.messages.create(
    model="claude-opus-5-6", max_tokens=1024, messages=messages, tools=tools
)

final_text = next(
    block.text for block in final_response.content if block.type == "text"
)
```

Keep `tool_results` as a single list, even when Claude made several calls in parallel. The last expression returns the text of the first text block, which is how you read the final answer.